**Blocking sandboxed reads of `.pem` files on Linux and WSL2 in Claude Code**

Keeping sandboxed commands from reading `.pem` files on Linux or WSL2 takes one pattern per top-level directory, for example `/srv/**/*.pem` for files under `/srv`. A single pattern anchored at the root, `/**/*.pem`, matches no path on these platforms and stops no reads, because no directory name precedes its wildcard. The patterns go in the `sandbox.filesystem.denyRead` array of a Claude Code settings file:

```json
{
  "sandbox": {
    "filesystem": {
      "denyRead": ["/srv/**/*.pem"]
    }
  }
}
```